# Signing secrets for organization webhook endpoints in the Claude API

An organization webhook endpoint in the Claude API has a signing secret, which is the value that webhook deliveries are signed with. The API has one operation for swapping that value out, named Regenerate Organization Webhook Endpoint Signing Secret:

```
POST /v1/organizations/webhooks/{webhook_endpoint_id}/regenerate_signing_secret
```

The operation is a replacement. The endpoint gets a new signing secret, and the previous one stops working immediately. The two secrets are never usable side by side, because the old one is finished as soon as it has been replaced.

A successful call answers with HTTP status 200 and a `BetaOrganizationWebhookEndpointSigningSecret` object. The object carries a single field, the string `signing_secret`:

```json
{
  "signing_secret": "signing_secret"
}
```

Two properties of this value matter in practice. First, deliveries are signed with it from that point on. Second, this response is the only place where it appears. No other response from the Claude API returns the new secret, so the caller has to capture it when it arrives.

The feature has limits on who can use it. Organization webhook endpoints are in beta, and each request needs the header `anthropic-beta: webhooks-2026-10-07`. Anthropic turns the feature on separately for each organization. Organizations with HIPAA readiness enabled cannot use organization webhook endpoints, and that exclusion covers the regenerate operation too.